Cox Automotive presents AI-generated content to the user for validation and acceptance in all of the Claude use cases that Anthropic's case study describes. Those use cases are VinSolutions CRM (dealer emails and texts), Autotrader Private Seller Exchange (used vehicle listing descriptions), Dealer.com managed services (blog posts and landing pages) and internal data governance (dataset descriptions). The step provides an extra layer of oversight to ensure accuracy.